**Headers of the Delete Skill endpoint**

The Claude API's beta Delete Skill endpoint, `DELETE /v1/skills/{skill_id}`, lists three request headers, and each of them is optional:

- `anthropic-version`, a string
- `anthropic-beta`, an array of `AnthropicBeta` values
- `anthropic-workspace-id`, a string

The example curl requests for this endpoint set `anthropic-version: 2026-10-21`, and the Claude Platform on AWS example also sends `anthropic-workspace-id`.